`created_at` accepts four dotted suffixes on the Activity Feed of Anthropic's Compliance API: `created_at.gte`, `created_at.gt`, `created_at.lte`, and `created_at.lt`. They define a time window and work alongside the feed's other filters. This cURL request returns file uploads from April 1, 2026 onward:

```bash
curl --fail-with-body -sS -G \
  "https://api.anthropic.com/v1/compliance/activities" \
  --data-urlencode "activity_types[]=claude_file_uploaded" \
  --data-urlencode "created_at.gte=2026-04-01T00:00:00Z" \
  -H "x-api-key: $ANTHROPIC_COMPLIANCE_ACCESS_KEY" \
  -H "anthropic-version: 2026-10-21"
```